The operational notes of the Phone API Service Pattern example, found in the Zoom plugin of Anthropic's knowledge-work-plugins repository, give two pieces of advice for a Zoom Phone migration. Developers are told to add explicit logging whenever the fallback fields `call_logs` or `call_path` are encountered, and to remove the fallback path once the migration is complete. The `call_logs` fallback is visible in the example's `getCallHistory` function:

```javascript
data.call_history || data.call_logs || []
```